Site supervisors at a construction firm log defects in a PHP app, which already holds a Claude session in `$session`. The developer needs to pass the session a plain request from a supervisor and first tried handing over a bare string.

In the Anthropic PHP SDK, a message reaches a session as an event, through the beta method `$client->beta->sessions->events->send()`. Its first argument is the session ID, and the named `events` argument is an array of events:

```php
$client->beta->sessions->events->send(
    $session->id,
    events: [
        [
            'type' => 'user.message',
            'content' => [['type' => 'text', 'text' => 'Summarize the open issues']],
        ],
    ],
);
```

A user message event has `'type' => 'user.message'`. Its `content` is a list of blocks, and a text block has `'type' => 'text'` with the words under `'text'`. The supervisor's request replaces that inner string, and the surrounding arrays stay the same.